**Q: I'm in `acceptEdits` mode, so Claude Code shouldn't be asking about file edits. Yet it prompts me every time Claude touches my mod. Is this a bug?**

No, that prompt is expected. A mod is a Claude Code plugin with a hooks module as its entry file, and you probably loaded yours like this:

```bash
claude --plugin-dir ./first-mod
```

Any directory loaded through `--plugin-dir` is a protected path. For such a directory, the `acceptEdits` permission mode behaves as `default` mode does: Claude Code asks you to approve each edit that Claude makes to the mod. So if Claude changes the hooks module several times, perhaps once for the feature and again to fix something `claude plugin validate` reported, you approve each of those edits. Use Claude Code v2.1.287 or later for mods.